# After-action review: enabling `gateway` egress mode on a staging cluster

This review covers the final step of installing `cma-egress`, the egress gateway of self-hosted Claude Managed Agents, on a Kubernetes staging cluster. The gateway is the proxy between sandboxes and the internet. Its server side was already on.

**Change applied.** We edited `cma-values.yaml` and kept the other `egress` values in the file. The addresses below are examples. Each cluster supplies its own gateway address, Service names and API endpoint.

```yaml
egress:
  mode: gateway
  gateway:
    serviceIP: 34.118.224.53
    serverService: cma-server
    serverEgressService: cma-server-egress
    apiServerCIDRs:
      - 203.0.113.10/32
```

**Finding 1: the API port.** `kubectl get endpoints kubernetes -n default` printed a port other than 443, so we also set `egress.gateway.apiServerPort`. Had Amazon VPC CNI been enforcing network policy here, the port would have stayed at `443`. We would then have added the `CLUSTER-IP` from `kubectl get service kubernetes -n default` to `apiServerCIDRs` as a `/32`, alongside the endpoint's addresses.

**Finding 2: the upgrade stopped.** Helm reported a conflict over `.spec.replicas`. An earlier step had scaled the dispatcher to zero. We scaled it to one replica and repeated the upgrade:

```bash
kubectl -n cma scale deployment cma-dispatcher --replicas=1
helm upgrade cma kubernetes/chart --namespace cma -f cma-values.yaml --wait
```

**Finding 3: every request returned `503`.** The gateway identifies each sandbox by its pod's address, which means that address has to arrive without alteration. When all requests fail with `503`, the probable cause is a cluster network that rewrites pod addresses. The `--masquerade-all` option of kube-proxy does that, and it was set on this cluster.

**Follow-up.** Before the production change, check the API endpoint's port, whether Amazon VPC CNI enforces network policy, and whether anything rewrites pod addresses.